**Remote Control and artifact browser tabs**

Remote Control lets you send prompts to a Claude Code session from claude.ai, Claude Desktop, or the Claude mobile app. When a prompt sent that way leads Claude to publish an artifact (a live web page on claude.ai), no browser tab opens on the machine that is running the session. The browser does open on that machine later, the next time Claude publishes the artifact in response to a prompt typed at the terminal.